**Q: So the Zoho Books plugin for Claude isn't read-only? I heard it can change my customer and vendor records too, even in bulk.**

You heard correctly. Besides answering questions about your accounting data, the Zoho Books plugin for Claude can keep records up to date in Zoho Books. It can add, update or delete four kinds of records: customers, vendors, items and taxes. Bulk edits are supported as well, since its Claude marketplace listing includes changes across many records in one request. Updating a group of items or vendors therefore doesn't require a separate message for each one.